**New message or same message for tool results**

The maintenance planner for a wind farm runs long turbine simulations in the background, and its developer appends a fresh `user` message every time results are ready. Sometimes two result messages sit back to back, with a stale "still running" note beside the final answer for the same call.

Async tools on the Claude Messages API, available on supported models such as `claude-opus-5-6`, let a call get a running result first and a late (final) result afterward. Placement depends on the last message. When Claude has responded since the previous results, add a new `user` message. When it hasn't, put the results in that existing `user` message and let a call's newer result replace its older one. In Python, `last_results` holds the results that have no response yet:

```python
if last_results:
    messages.pop()
for result in results:
    last_results[result["tool_use_id"]] = result
messages.append({"role": "user", "content": list(last_results.values())})
```